**Planning brief: a release that touches the model, the tools and the prompt**

Next week's release upgrades our Claude API agent's model, adds a tool and reworks the system prompt template. Prompt caching can be invalidated silently by changes smaller than these: a tool list in a new order, a timestamp interpolated into the system prompt, or an earlier message that gets edited. We plan to watch the rollout with cache diagnostics. It compares two consecutive requests and says whether they parted ways in the model, the system prompt, the tools or the message history, so that we fix the actual cause.

**Does the upgrade stay within support?** We move from claude-opus-5-5 to claude-opus-5-6, and both are supported. The other supported models are claude-opus-5, claude-opus-4-8, claude-opus-4-7, claude-opus-4-6, claude-opus-4-5-20251101, claude-fable-5-2, claude-fable-5-1, claude-fable-5, claude-mythos-5-2, claude-mythos-5-1, claude-mythos-5, claude-mythos-preview, claude-sonnet-5-6, claude-sonnet-5-5, claude-sonnet-5, claude-sonnet-4-6, claude-haiku-5-5 and claude-haiku-4-5-20251001. The feature is stable on two platforms: the Claude API and Claude Models on Google Cloud (Anthropic managed).

**What does the comparison work from?** It uses a fingerprint of each opted-in request, made of cryptographic hashes and estimated token counts. Raw prompt content is never part of it. The fingerprint exists to be compared with the next request and serves no other purpose. Its retention is limited in time, and its scope is the calling organization and workspace.

**How is it classed for zero data retention (ZDR)?** Eligibility is "qualified". Neither prompts nor Claude's outputs are stored, but the fingerprint of hashes and token-count estimates is kept briefly. Covered Models are subject to restrictions.